`--node-versions` is an option of `pnpm test:ecosystem` in the Anthropic TypeScript SDK repository. It takes a list of Node majors and runs each project that sets `perNodeVersion` in its `project.json` once per listed, installed major, instead of once under the current `node`.

```sh
pnpm test:ecosystem --node-versions 20,22,24
```

The option finds each major where actions/setup-node, nvm, fnm or volta install it, or in `$ECOSYSTEM_NODE_<major>`, which points to a bin directory.